Suppose a Claude Pro subscriber spends $5 of a $20 allowance on Claude Agent SDK usage during one billing cycle. The next cycle begins with $20 again, not $35, because the leftover $15 isn't carried forward. This reset without rollover is how the Agent SDK monthly credit works for eligible users on Pro, Max, Team, and Enterprise plans from June 15, 2026.